Someone who works in Claude Code, Cursor, VS Code and ChatGPT, and who wants agent memory without running infrastructure, matches the case that Mnemoverse describes in its Claude marketplace listing. The company claims that one key works in each of those four products and that its persistent memory for AI agents is hosted, leaving nothing to run. The plugin that carries this claim is MCP Memory.